**My support agent on Claude Managed Agents only ever talks to our help center. Which setting locks its outbound traffic to that?**

Look at the environment's networking. In Claude Managed Agents (beta), set `networking.type` to `limited`, then list just the hosts the agent needs in `allowed_hosts` (`allowedHosts` in Java and PHP, `AllowedHosts` in C# and Go). For your agent that list has one entry, the help center's host.

Include `networking` in every environment create request, because a request that omits it might get `unrestricted`. Files, memory stores, and GitHub repositories that you attach remain available to the agent whatever `allowed_hosts` contains. This setting covers cloud environments; with a self-hosted sandbox, you set the equivalent limits in your own firewall.